Saving a note for a later session looks like writing any other file, from the viewpoint of an agent in Claude Managed Agents. An attached memory store (beta) is mounted as a sandbox directory, so the tools that handle the rest of the filesystem handle memory too. Amazon Bedrock replaces the mounted directory with service-run memory tools, and self-hosted sandboxes hold a synchronized copy in place of a live mount. Wherever file tools do the work, one setting is required when you create the agent: enable the agent toolset.